Dana, a product manager, received a static image of daily signups. In a review meeting she wants to point at a spike, read its exact value and zoom in on that week.

The difference comes down to which Python library the create-viz skill uses. This skill, from Anthropic's Data Analyst plugin, defaults to matplotlib with seaborn, which it treats as best for static, publication-quality charts. It treats plotly as best for interactive charts or for requests that ask for interactivity.

To get hover, zoom and filter, Dana mentions the word "interactive" in her request, and the skill says Claude will then use plotly:

```
/create-viz Show daily signups as an interactive line chart
```

For a figure going into a written report, she leaves the word out and the matplotlib and seaborn default applies.